**Missing data and citations in competitive-analysis**

The `competitive-analysis` skill in Anthropic's anthropics/financial-services repository does not allow blanks where competitor data is missing. A gap is shown as "-" or "N/A", and estimates carry an "[E]" flag. The skill also requires a citation for every number in the deck, naming the company, the document and the date in this form:

```
[Company] [Document] ([Date])
```